**Version 1.1.2: the minimum for MCP App file downloads**

Before adding an export button to an MCP App (an MCP server's interactive UI, shown in Claude), a developer should confirm that the installed SDK is at 1.1.2 or newer. That is the lowest release that meets the requirement for `app.downloadFile`, the method that saves a file such as a CSV export to the user's device. The package to check is `@modelcontextprotocol/ext-apps`. Meeting the version requirement is one of two conditions: Claude also has to offer downloads where the app appears, which the app learns from `app.getHostCapabilities()?.downloadFile`.